`CreateInference`, `CountTokens` and `CreateBatchInference` are three distinct IAM actions on Claude Platform on AWS, each tied to its own `POST` route:

```text
CreateInference       POST /v1/messages
CountTokens           POST /v1/messages/count_tokens
CreateBatchInference  POST /v1/messages/batches
```

The first authorizes sending a message, the second counting tokens, and the third creating a message batch. The routes share the `/v1/messages` path, but the permissions are separate.